Two scans of one document come back with different findings, and a support engineer has to explain how that can happen. One documented cause appears in Anthropic's customer story about Wiz, a cloud security platform whose code is written in Go. Before its migration with Claude Code, Wiz parsed PDF files in more than one way. Some environments ran pypdf, a Python library, inside a resource-intensive sandbox, essentially a mini virtual machine, which hurt performance and couldn't run everywhere. Other environments relied on incomplete Go packages. Different tools therefore produced different results for the same file. "We had a large discrepancy," said Liron Levin, a software engineer on Wiz's Data Security Posture Management team. Wiz's answer was to migrate pypdf to Go with Claude Code and consolidate the fragmented implementations into a single codebase.